# Code review: an Admin API rollout script for Enterprise Frontier Safeguards

A platform team that offers Enterprise Frontier Safeguards (EFS) to customers on Claude Platform submitted this outline for a Go script that enables EFS on an existing workspace:

```text
1. Admin API request: attach bucket
     SafeguardsStorage  = bucket A
     TranscriptsStorage = bucket B
2. Admin API request: turn off Human Review
3. Note: "Access Transparency now covers our whole organization"
```

**Comment on the buckets.** The Go field names are correct, and C# uses the same ones. Java and PHP spell them `safeguardsStorage` and `transcriptsStorage`, and the base names are `safeguards_storage` and `transcripts_storage`. The values are the problem: both fields should name the same bucket.

**Comment on steps 1 and 2.** Merge these. EFS is turned on in one request that attaches the bucket and turns off Anthropic Human Review together. As written, step 1 runs while Human Review is still on, and Anthropic can refuse a bucket or customer-managed key attachment in that state.

**Comment on step 3.** The note overstates the effect. Access Transparency, the Compliance API record of access to your data by Anthropic personnel, turns on for this workspace only. Other workspaces get no records unless it was already on organization-wide. Please add that the change is permanent, and that attaching a bucket is itself a trigger, whereas merely registering one is not.

**Alternative.** The Claude Console covers the same task. On the workspace's **Data retention** page, select **Enterprise Frontier Safeguards**, choose one bucket for both storage settings, add the key if one is used, and save.